The Agility CMS plugin for Claude includes six skills, each with its own description of the work it handles. They are named brand-voice, build-frontend, build-pages, content-modeling, edit-content and get-started. In that order, they deal with copy that matches a brand's voice, website front ends that read from Agility CMS, a site's page structure, the structure of an Agility CMS instance, individual content items, and initial setup.